**Why is ultrathink sometimes rainbow-colored in my Claude Code prompt and sometimes plain?**

The coloring tells you whether the keyword can take effect. In the Claude Code terminal, ultrathink can raise a turn to xhigh effort on supported models, and the word appears in rainbow colors only where it is able to raise effort. It gets no rainbow colors when it is quoted, when it is part of a file path, or when a lower effort limit holds it back. If you typed it expecting more effort and see no rainbow, check those three cases.